A retailer moves its returns assistant from the Claude API to a cloud provider, and the developer assumes that trimming old messages will stop mattering there. It still matters. Preserved thinking, the check that a `thinking` block's `signature` matches the history sent with it, also runs on Amazon Bedrock, Claude Platform on AWS, Google Cloud and Microsoft Foundry. Models with preserved thinking include Claude Fable 5.2 and Claude Haiku 5.5.

Platforms that offer the related betas use the same beta names. Each beta's own page lists its platforms, so confirm that the controls are offered before relying on them.

On every platform the response is the only place where the result is visible, so the retailer's logging has to capture it there. The diagnosis header, which names the first failing block's cause, may be absent on a 200, because forwarding it is up to the platform.